Seeing more than a length for messages sent with SendUserMessage or Cowork's message tool in Claude Code telemetry depends on response logging, enabled with `OTEL_LOG_ASSISTANT_RESPONSES=1`. Without that setting, only the length of the text is shown. Claude Code 2.1.332 introduced this rule, and the place it applies is the OpenTelemetry `tool_input` field.